Deflection rate and average handle time (AHT) are business-impact metrics for a Claude customer support chatbot. Deflection rate is the percentage of customer inquiries that the chatbot handles successfully without human intervention. A typical target is 70–80 percent, depending on how complex the inquiries are. AHT is the average time the chatbot takes to resolve an inquiry. It varies widely with the complexity of issues, so the general aim is relative: a lower AHT than human agents achieve.